**Any-membership semantics of `group_by[]=rbac_group_id`**

`group_by[]=rbac_group_id` on the Claude API's Get Token Usage By Dimension endpoint (`GET /v1/organizations/analytics/usage`, in beta) breaks usage out by RBAC group, or team, using any-membership semantics. A user who belongs to several groups adds their full usage to the row of every one of those groups. The named-group rows therefore overlap, and adding them up can produce a figure larger than the organization's total. The true organization total comes from running the same query without `group_by[]`. The endpoint is not available to organizations with HIPAA readiness enabled.